**`list_cost` (Claude Managed Agents, beta)**

`list_cost` is an optional field of type `BetaMonetaryAmount` in the `usage` object of a Claude Managed Agents `session.usage` event. It states what the session has cost cumulatively, summed over all of its turns, and the pricing applied is the public list rate. Since `session.usage` is a periodic snapshot, the amount reflects the session's total at the time given in the event's `processed_at`.